For work at the level of whole Supabase projects, Claude can draw on tools named `create_project`, `pause_project` and `restore_project`, together with `list_projects`, `get_project` and `get_project_url`. Organizations are covered by `list_organizations` and `get_organization`, while cost is covered by `get_cost` and `confirm_cost`. All ten belong to the Supabase connector, which is listed in the Claude marketplace.